An agent that needs nothing beyond a model choice at `standard` speed can be created in Managed Agents (beta) with just the model's ID as a string. Once it needs a speed setting, an effort level or a pinned inference geography, the string has no room for them, and the ID moves into an object with `speed`, `effort` or `inference_geo` next to `id`. Both forms are values of the `model` parameter on agent create.

```typescript
model: "claude-opus-5-6"                           // standard speed
model: { id: "claude-opus-5-6", effort: "high" }   // full config object
```